**Q: Which fonts do Claude for Manufacturing pages use, and where are they loaded from?**

All three come from the IBM Plex family. The plugin's artifact style guide assigns IBM Plex Sans Condensed to `--font-display`, IBM Plex Sans to `--font-body` and IBM Plex Mono to `--font-mono`, each followed by fallback fonts. They load from Google Fonts, which the guide describes as the one host the artifact sandbox allows.

```css
--font-display: 'IBM Plex Sans Condensed', 'Arial Narrow', sans-serif;
--font-body: 'IBM Plex Sans', -apple-system, BlinkMacSystemFont, sans-serif;
--font-mono: 'IBM Plex Mono', 'SF Mono', Consolas, monospace;
```

```html
<link rel="preconnect" href="https://fonts.googleapis.com">
<link href="https://fonts.googleapis.com/css2?family=IBM+Plex+Sans+Condensed:wght@500;600&family=IBM+Plex+Sans:wght@400;500;600&family=IBM+Plex+Mono:wght@500&display=swap" rel="stylesheet">
```